Working on venue wifi depends on one design choice, according to the HOST.md runbook in anthropics/cwc-workshops: connections start on the laptop and go out. Each player's Minecraft bot connects outbound to a central event server, and the cloud agent reaches the bot through that link. Nobody in the room sets up a tunnel, and no laptop exposes anything. The event built this way is Agent Battle, the hands-on Claude Managed Agents workshop in which agents compete for diamonds.